A tutoring app sends a growing conversation to the Claude Messages API (`POST /v1/messages`) on every turn. Its developer, Idris, wrote a helper that walks backward through the request, finds the final content block that can be cached, and attaches a caching marker to it by hand. The helper needs attention whenever the request layout changes.

The optional top-level `cache_control` body parameter does that job for him. Placed in the request body beside `model`, `messages` and `max_tokens`, it automatically applies a cache_control marker to the last cacheable block in the request. Idris no longer has to locate that block in his own code. The parameter takes a `CacheControlEphemeral` value, the same type that individual content blocks accept in their own `cache_control` field, or `null`. He deletes the helper and sets the parameter once where the request body is built.